Keeping a single bash process running for all of Claude's commands preserves state, but it creates a reading problem: the output pipe stays open and never signals end-of-file, so nothing shows where one command's output stops. The fix in a Claude API bash tool implementation is to write the command to stdin followed by an `echo` of a string generated for that call, flush, and collect stdout lines until the string comes back. That string is the sentinel. In Python:

```python
sentinel = f"__CLAUDE_BASH_DONE_{uuid.uuid4().hex}__"
self.process.stdin.write(f"{command}\necho {sentinel}\n")
self.process.stdin.flush()
```